**`max_retries=0` and `max_retries=5` (Anthropic Python SDK)**

`max_retries` is the option that configures or disables retries in the Anthropic Python SDK, and its default is 2. On the constructor it sets the default for all requests, where `0` turns retries off. Through `with_options()` it applies to one request.

```python
from anthropic import Anthropic

client = Anthropic(max_retries=0)  # no retries for any request

client.with_options(max_retries=5).messages.create(
    max_tokens=1024,
    messages=[{"role": "user", "content": "Hello, Claude"}],
    model="claude-opus-5-6",
)
```